**After we upgraded from Claude Opus 4.6 to a newer model, the same documents started counting as more tokens. Did something change?**

Yes, the tokenizer changed. A tokenizer is what splits text into tokens, and the current one was introduced with Claude Opus 4.7. It packs fewer words into each token than the one before it. On the current tokenizer, 1M tokens is roughly 555k words, or about 2.5M Unicode characters. Models before Claude Opus 4.7 fit about 750k words into the same 1M tokens.

So a 1M-token context window on a current-tokenizer model such as Claude Fable 5.2 holds noticeably less text than 1M tokens did on Claude Opus 4.6. Both word counts are approximations, so redo any sizing estimates built on the older 750k figure and leave some margin.